**Checklist, please: putting our team's wiki-search MCP server behind the tunnel I already tested.**

Starting from the working stack of the MCP tunnels quickstart for Claude Platform (research preview), do three things in this order:

1. Make the server available to the stack. Either add it to `docker-compose.yaml` or run it on the same Docker network.
2. Add a route for it in `config/mcp-proxy.yaml`. The sample's entry under `routes`, `echo: http://hello-mcp:9000`, shows the shape: a subdomain as the key and the server's address as the value.
3. Restart the proxy:

```bash
docker compose restart mcp-proxy
```

The quickstart stack is intended for local testing. For production, use Deploy with Docker Compose or Deploy with Helm.